**Rejecting bad arguments before a Python MCP tool runs**

A call to the weather server's `get_forecast` tool with a latitude of -100 never reaches the function body. The Python SDK for the Model Context Protocol (MCP), 2.4.0 or higher, turns it away first, because the parameter declares a lower bound of -90. Limits like this are written as `Field` constraints inside `Annotated`, and the SDK copies them into the tool's input schema. The `get_alerts` tool uses the same mechanism to require a state code of exactly two characters:

```python
state: Annotated[str, Field(min_length=2, max_length=2, description="Two-letter US state code (e.g. CA, NY)")],
```